A hobbyist who spends weekends hiking wants to try the road trip planner quickstart from Anthropic's claude-quickstarts repository, and he wonders whether the park and forecast data will cost him money.

The quickstart needs two vendor keys, and both have a free route. `NATIONAL_PARK_SERVICE_API_KEY` comes from the National Park Service developer page at `https://www.nps.gov/subjects/developer/get-started.htm`; it is free and is emailed instantly. `WINDY_API_KEY` comes from Windy at `https://api.windy.com/point-forecast/docs`, where he should pick the free tier of the point-forecast product.

With both keys in hand, he copies the example environment file and fills in the two values:

```bash
cp .env.example .env   # then fill in the two vendor keys
```